**Seeing who builds products with Claude**

Jonas is writing a business school paper on companies that put AI into the products their customers use. He wants real examples of businesses that chose Claude, Anthropic's AI model, and he is tired of piecing names together from scattered articles.

The Powered by Claude directory gives him a list. It names businesses that use Claude to build what Anthropic describes as "better, faster, and safer product experiences for their customers." Jonas can find the directory on Anthropic's partners page at claude.com/partners.

If he quotes that phrase, he should attribute it to Anthropic, since the description is the company's own. He should also keep the Powered by Claude directory distinct from Anthropic's services and reseller partner directory, which lists firms that help businesses buy, deploy and build with Claude.